# Glossary: organizations and key reach in Claude Enterprise

These terms describe which organizations an Enterprise Admin API key can act on.

**Parent organization.** The organization that a Claude Enterprise organization normally belongs to. One parent can hold several organizations.

**Linked organization.** Any of the organizations held by the same parent.

**Default reach.** For most scopes, a key acts on the organization it was created in and no other. Three families of scopes can go further: Compliance API, group, and audit scopes.

**Compliance API scopes.** These are `read:compliance_activities`, `read:compliance_user_data`, `delete:compliance_user_data`, and `read:compliance_org_data`, and they work only while the Compliance API is on. The place of creation matters for a new key: only one created at admin.claude.com reaches all linked organizations with these scopes.

**Group scopes.** These are `read:rbac_groups` and `write:rbac_groups`. Their target is groups, and a group is the property of the parent organization, shared among its linked organizations. That shared ownership is why the scopes can extend past the organization where the key was made.

**Audit scope.** This is `read:org_audit`, a read-only scope for security audits that only the primary owner can put on a key. A new key with it is limited to its own organization. Where a key with this scope reaches all linked organizations, it can read the Compliance API of every one of them, and the Plugins API of those that have access to the Plugins API.